**Q: If I just say "connect my ERP," what's wrong with that as a request? It seems clear enough to me.**

It has no definition of done. The build-connector skill in Anthropic's Small Business plugin warns that such a request becomes a project, stalls, and leaves the owner concluding that the whole capability doesn't work. So the skill tells Claude not to accept it as the requirement, and to ask about first use instead:

```
What would you do with it first? If it's "see open work orders in my morning
brief," that's buildable this afternoon. The whole system is a bigger
conversation.
```

The rule it draws is to start with one endpoint that unblocks one thing.